Kwame types on a compact keyboard where the escape key is an awkward reach, so in vim he has always used a control chord to stop inserting text. He wants the same habit to work when editing prompts in Claude Code, and on one machine the chord does nothing.

In Claude Code's vim editor mode, enabled through `/config` → Editor mode, both `Esc` and `Ctrl+[` enter NORMAL mode, the mode where keys act as commands rather than text. Either one works from INSERT mode and from VISUAL mode.

The version matters in one case: in terminals that use the Kitty keyboard protocol, `Ctrl+[` requires Claude Code v2.1.242 or later. If Kwame's terminal uses that protocol and his Claude Code is older, he can update or press `Esc` instead.